`/model`, `/effort`, and `/fast` work in the dispatch input of Claude Code's agent view, the text field at the bottom of the research-preview screen opened with `claude agents`. Type one, press `Enter`, and sessions you dispatch afterward start with that setting. The choice belongs to that agent view window and is never written to a settings file. Claude Code v2.1.299 or later is required for `/effort`, for `/fast`, and for `/model` typed with nothing after it.